Claude Code's auto mode uses a classifier to screen tool calls, and a block from that classifier does not normally end the work. Anthropic says Claude usually finds a safer way to proceed on its own or asks the user directly for the go-ahead. There is a limit on repeated blocks: if Claude can't make progress, defined as three blocks in a row or twenty across a session, Claude Code falls back to manual approvals.